**Reading a run for signs that a skill was consulted**

Execution logs, tool call histories and verbose output are forms of observability through which most agent clients show the skills an agent consulted on a task. Someone testing an Agent Skill's `description` looks there for one event, the loading of the skill's `SKILL.md`. If that load happened, the skill triggered. If the agent proceeded with the work and never consulted the skill, it did not trigger. Details vary, so check the documentation of the client in use.